`max_retries=10` gives the client in Anthropic's Python async tool loop tutorial for the Claude Messages API up to 10 retries of a failed request, compared with the SDK default of 2:

```python
client = anthropic.Anthropic(max_retries=10)
```

These retries usually take under a minute, or longer if the API says how long to wait. When the last retry fails, or the error is one that the SDK doesn't retry, the loop ends and the cleanup stops the background work. Work that must survive longer needs code that catches overload and connection errors and sends the request again while calls are running, with a delay and a limit.